Monday morning leaves Farid, an operations lead at a payments startup, with two jobs. He has to follow up on suspicious accounts waiting for a closer look, and his manager wants to know what the checks are costing and how many applicants get through. The Didit plugin in the Claude marketplace covers both. According to its listing, the Didit MCP server lets users run investigations across cases, blocklists and review queues. The same listing says users can track billing, credit balance and live conversion rates. Because the server gives Claude access to Didit's identity and fraud tools over natural language, Farid can ask Claude about the review queue and then about the remaining credit balance in ordinary sentences.